**Q: Could you give me a checklist for putting a Claude Tag channel back to inherited settings without losing its sessions?**

Use a channel reset, which keeps both sessions and memory. With the Claude Tag API (beta; Claude Enterprise organizations only):

1. Clear each setting on the channel, leaving out the reply mode, which can't be cleared.
2. If the request comes back with `runner_pool_restricted`, send it again without the environment setting.
3. Detach each Claude Tag Bundle if you also want the channel's own Bundle attachments gone.

One side effect to plan for: once reset, the channel inherits whether Claude is on. Check the inherited value if you care which state the channel ends up in.